**Client-side refusal fallback: platform list**

Client-side refusal fallback is Claude SDK middleware that retries refused requests on fallback models. It's in beta on each of these platforms:

- Claude API
- Amazon Bedrock
- Amazon Bedrock (bedrock-runtime)
- Claude Platform on AWS
- Claude Models on Google Cloud (Anthropic managed)
- Claude Models on Google Cloud (Google managed)
- Microsoft Foundry